**The `check` key**

`check` is an optional key in a schema entry for Anthropic's clinical-note-extract skill, found in the anthropics/healthcare repository. Its form is `{kind, ...params}`, and it states how an extracted value is validated afterward by the orchestrator, the calling session that runs the validation pass. That pass dispatches on `kind`. The worker, the subagent that extracts values from a clinical note, sees `check` but does not run it. Here `kind` is `range` and the rest are parameters:

```json
"check": {"kind": "range", "min": 5, "max": 150, "unit": "%"}
```